**Long answers from Claude Opus 5.5 take a while to finish generating. What do I add to my Python call to opt into the quicker option?**

Add `speed="fast"`. That opts the Messages API request into fast mode, which offers up to 2.5x higher output tokens per second at premium pricing. The benefit applies to output rate, not to time to first token. On the Claude API with the Python SDK:

```python
client = anthropic.Anthropic()

response = client.messages.create(
    model="claude-opus-5-5",
    max_tokens=4096,
    speed="fast",
    messages=[{"role": "user", "content": "Write a migration plan for this schema"}],
)
```

Microsoft Foundry is the exception. There, the request omits `speed` and goes to a deployment of the fast mode model, whose ID ends in `-fast`. Check that your platform lists your model, because a fast request to an unsupported model generally returns an error.